Re-entering a gateway address that is already registered in the same Claude Tag organization runs the connection check again, unless you skip it, and then moves to the bundle step. The new run doesn't change the stored result. It does count toward the check limit, under which the console refuses a check that runs many times in quick succession.